**We generate very long reports overnight and nobody waits on them. How do I get more output from Claude Sonnet 5 in one response, and would that work on other models too?**

Send the jobs through the Message Batches API with the beta header `output-300k-2026-03-24`. With that header, Claude Sonnet 5 supports up to 300k output tokens. The feature is in beta and applies to batches only; the synchronous Messages API limit for Claude Sonnet 5 stays at 128K tokens.

The other models that support the same header on the Message Batches API are Claude Opus 5.5, Claude Opus 5, Claude Sonnet 5.5, Claude Haiku 5.5, Claude Opus 4.8, Claude Opus 4.7, Claude Opus 4.6, and Claude Sonnet 4.6.